A successful write is no proof that an organization's users can still get through its Claude IP allowlist. A script could drop every office range and pass, as long as its own sending address stays on the list. With the allowlist off, even that test is skipped. Restoring a dropped range also fails if the range exceeds the allowlist limits. This is the extent of the safeguard on the beta Admin API's `POST /v1/organizations/ip_allowlist`.